So that the check of accounts against the estate plan is never left unfinished when a turn ends, the work goes to a foreground subagent, with `run_in_background: false`, whose output returns as the call's result within that turn. A manual comparison is the backup in three cases: an error on dispatch, a refusal at the concurrent-subagent limit, or no reply by the point the turn would close. The call is `Agent(claude-for-financial-advisors:titling-compare)`, made in Step 5 ("Compare") of the estate-and-tax-brief skill in Anthropic's Claude for Financial Advisors plugin.